**Q: Haiku subagents: full toolset or subset?**

A subset. In the decomposed auto-claims agent from the Claude Cookbook's "Cost Optimization on the Claude API" (August 9, 2026), each Haiku subagent runs its own tool loop on one well-scoped task and receives only the tools for that task. This Python excerpt shows two of the five pairings, where `subagent` is a helper function defined in the notebook:

```python
for task, tools in [
    ("Report coverage in force, policy status, inception date, exclusion codes, and excluded drivers.",
     {"get_policy"}),
    ("Report the repair estimate total and the payout after deductible.",
     {"lookup_repair_estimate", "calculate_payout"}),
]:
    line, c, _, n = subagent(f"Claim {claim['id']}: {task}", tools)
```

The other three cover loss details (`get_claim`), claim history (`get_claim` and `get_customer_history`) and the fraud record (`check_fraud_signals`). A single Sonnet call then decides from their findings.